Halfway through a long answer from Claude Code, a data analyst on a Mac realizes that he needs to get on with something else. He wants the answer to finish without him watching, and he remembers losing a response this way before.

Claude Code 2.1.153 addressed that loss. Running `/bg` while Claude is responding continues the response in the background session. Before that release, the response was dropped.

```
/bg
```

The release carried a second change for background work, specific to macOS. Background agents appear as "Claude Code" in the Privacy & Security settings, and they keep their permission grants across upgrades. If the analyst grants a background agent a permission there, he looks for it under the name "Claude Code", and the grant stays in place when he upgrades Claude Code.